**If I disable auto-compact in Claude Code, do I lose compaction altogether?**

No, you can still compact by hand. The `/compact` command keeps working while auto-compact is off, so you decide when the conversation gets compacted instead of Claude Code doing it as context nears the auto-compact window.

There is one side effect people miss: idle compaction is tied to auto-compact, and turning auto-compact off turns idle compaction off with it. Auto-compact is on by default. You can disable it by setting `autoCompactEnabled` to `false` in a settings file, by toggling **Auto-compact** in `/config`, or, for one session, with the `DISABLE_AUTO_COMPACT` environment variable.